**Q: I'm passing my plugin ID as the string argument of `Plugins.Versions.Get` in Go, exactly as I do for `Versions.List`. That's the right order, isn't it?**

A: No, the two methods differ. In the Anthropic Go SDK (anthropic-sdk-go), `client.Organization.Plugins.Versions.List` takes the plugin ID as its string argument, but the string argument of `client.Organization.Plugins.Versions.Get` is the version. The arguments of `Get` are the context, `version string`, and an `anthropic.OrganizationPluginVersionGetParams` value. Both identifiers are plain strings, so the Go compiler accepts the mix-up. The call sends GET /v1/organizations/plugins/{plugin_id}/versions/{version} and returns one `*anthropic.PluginVersion` plus an `error`.

```go
// params: anthropic.OrganizationPluginVersionGetParams
pv, err := client.Organization.Plugins.Versions.Get(ctx, version, params)
```